# Plan review: reorganizing a Cowork setup

A colleague on a Team plan drafted four steps for tidying up Cowork in Claude Desktop. Each step is followed by the reviewer's comment.

**1. "Share my Cowork project with the team."**
This can't be done. A Cowork project lives on your computer only and isn't shareable with teammates. A claude.ai project is a different thing, stored separately in your Claude account, and it can be shared on Team and Enterprise plans. Unlike a Cowork project, it holds no local folders.

**2. "Link our claude.ai project so that the two become one."**
Linking is useful, since it lets Cowork sessions draw on the claude.ai project's knowledge. It doesn't merge anything, and the claude.ai project stays where it is.

**3. "Point the storage folder in Settings at a folder I already use."**
Check for duplicate names first. When the chosen folder holds a different file under the same name, Claude Desktop moves that file into a subfolder with a name beginning `Replaced files`. Review that subfolder for edits worth keeping before you remove it. If your version was released before December 17, 2026, the file may be overwritten instead, so select an empty folder.

**4. "Delete the old storage folder straight afterwards."**
Hold off. Changing the setting copies your files to the new folder and leaves the old folder's files in place. Any project with a folder in the old location keeps using it, so the old folder has to remain for as long as you need those projects.